Copy, paste, change the path: that is how a developer at a piano-rental business turned a working call to `/v1/compliance/organizations` into a call for the company's connector list. The first command returns data, and the edited one returns 404 Not Found.

The edited command lacks a header. Connectors API endpoints under `/v1/organizations` require `anthropic-beta: ce-connectors-2026-09-16` on every request, and they answer 404 Not Found without it. With a Compliance Access Key that holds `read:compliance_org_data`, while the Compliance API is on, the full call is:

```bash
curl --fail-with-body -sS \
  "https://api.anthropic.com/v1/organizations/connectors" \
  -H "x-api-key: $ANTHROPIC_COMPLIANCE_ACCESS_KEY" \
  -H "anthropic-version: 2026-10-21" \
  -H "anthropic-beta: ce-connectors-2026-09-16"
```

Eligibility is worth checking too. The Connectors API is in beta for Claude Enterprise organizations, and it isn't available to organizations with HIPAA readiness enabled.